The Microsoft Entra tenant ID is a value to collect before federating Azure with the Claude API. The Azure portal shows it under **Microsoft Entra ID → Overview → Tenant ID**. A v2.0 Entra token contains it twice: as the `tid` claim, and inside the `iss` value `https://login.microsoftonline.com/<TENANT_ID>/v2.0`. Since the issuer URL already pins the tenant, matching `tid` in an Anthropic federation rule (the rule that matches token claims) serves only as defense in depth.